The managed settings editor on claude.ai, where Owners on Claude for Teams and Claude for Enterprise enter Claude Code server-managed settings, allows saving even when it shows an error for a valid setting. Its schema can lag behind Claude Code releases, which can produce the message `Errors detected in schema`. If the underlined JSON is a documented setting value or hook event and isn't a duplicate key, the admin clicks **Save with errors**. Claude Code validates the settings when it loads them.